Every quarter, a regional sales manager crunches numbers in a spreadsheet and then rebuilds the findings by hand as slides. He would like to hand over the whole job rather than two disconnected halves.

On February 24, 2026, Anthropic released an early research preview in which Claude handles multi-step tasks end-to-end across Excel and PowerPoint. Claude can use and pass context from one Office add-in to the other, which makes it possible to assign larger projects. Anthropic's own example was running an analysis in Excel and turning it into a presentation in PowerPoint, the same sequence as the manager's.

The research preview was made available for all paid plans on Mac and Windows. To get started, he would download the add-in for Claude in Excel and the add-in for Claude in PowerPoint.